The QA checklist of the `/validate-data` skill (data plugin, Anthropic's knowledge-work-plugins repository) has five reasonableness checks. Magnitude: numbers are in a plausible range, revenue isn't negative, and percentages lie between 0 and 100%. Trend continuity: time series show no unexplained jumps or drops. Cross-reference: key numbers match dashboards, previous reports or finance data. Order of magnitude: total revenue is in the right ballpark and user counts match known figures. Edge cases: the reviewer looks at what happens at boundaries such as empty segments, zero-activity periods and new entities.